**`tryAGI.Anthropic`**

`tryAGI.Anthropic` is the NuGet package where the community-built tryAGI SDK now lives. That SDK was previously published under the name `Anthropic`, in versions 3.X and below. As of version 10+, the `Anthropic` name belongs to the official Anthropic SDK for C#, the library for the Claude API. Any project that has to stay on the former community client must change its package reference from `Anthropic` to `tryAGI.Anthropic`.